Mechanics at a bike-share company ask Claude to build a repair-history file, then ask follow-up questions, only to be told that the file isn't there.

Container reuse in the code execution tool fixes this. Passing the container ID from an earlier response keeps created files available, as in this Python SDK example:

```python
client = anthropic.Anthropic()
tools = [{"type": "code_execution_20250825", "name": "code_execution"}]

first = client.messages.create(
    model="claude-opus-5-6",
    max_tokens=4096,
    messages=[{"role": "user", "content": "Save bike IDs 12, 40 and 77 to '/tmp/repairs.txt'"}],
    tools=tools,
)
second = client.messages.create(
    container=first.container.id,
    model="claude-opus-5-6",
    max_tokens=4096,
    messages=[{"role": "user", "content": "Count the bikes in '/tmp/repairs.txt'"}],
    tools=tools,
)
```

Python interpreter state can persist too, but that takes `code_execution_20260120` or later together with programmatic tool calling. Claude Haiku 4.5 lacks programmatic tool calling and REPL state persistence, so the newer versions behave like `code_execution_20250825` on it. Containers expire 30 days after creation.